# Chat or task: what automatic deletion takes in Claude Desktop on 3P

In Claude Desktop on third-party (3P), `chatSessionRetentionDays` governs idle chats and `taskSessionRetentionDays` governs idle tasks. The two kinds of session leave different things behind. A conversation started from the home screen that is a task follows the task column.

| Item | Chat | Task |
| - | - | - |
| The session | Deleted | Deleted |
| Its copies of attached files | Deleted | Deleted |
| Its outputs | Deleted | Deleted |
| Live artifacts (interactive pages) | Deleted, with exceptions | Stay |
| Designs and slide decks | Deleted if `artifactsEnabled` is `true` at that time, with exceptions | Stay until the user deletes them |

A chat's live artifact, design, or deck can stay when it is still in use (20.10192.0 or later) or when several chats changed it (20.3155.0 or later). Live artifacts belonging to chats deleted before Claude Desktop 4.16336.0 remain on the device.

The rule for designs and decks applies whether the app or the user deletes the chat. A copy made with **Duplicate** isn't removed with the chat and lasts until the user deletes it. From 20.24353.0 there are further cases in which a design or deck stays, some beyond the period. For instance, when the user deletes a chat, the app keeps a deck that the user had worked on before the chat began, and a design that a remaining deck shows. Designs and decks from a Code session are kept like a task's, until the user deletes them.

One cleanup needs both keys. With both set, the app removes the folder of a new task that stopped before the app saved it, after nothing in that folder has changed for whichever period is longer.